Someone running Claude Code from a Claude Free, Pro or Max account falls on the consumer side of Anthropic's product line, which has its own separate coverage. The same holds for those consumer plans in general. Commercial products, with Claude for Work and the Anthropic API as examples, are the ones that the Claude Help Center's list of Anthropic's certifications describes, so a reader should identify the product type before relying on that list.